**Persistence of UI state in the email agent demo**

Persistence is a design goal of the UI State and Components Specification for the email agent demo in `anthropics/claude-agent-sdk-demos`. UI state, meaning structured application data such as expenses, packages or tasks, is stored in the database and survives across sessions. Each state instance has a unique state ID, for example `financial_dashboard`, and the stored data is accessed through HTTP endpoints. The React components that render the state read it from the database.